Picture a web page that asks visitors to type a code shown by your app, then offers a Claude button for whichever app user the code points to. Since a person can forward that code, the page is an unsuitable place to start a sign-in, and a token in the page's URL has the same flaw. Environments where the callback can't return to the originating device, as with a chatbot, are excluded too. Both prohibitions are part of Sign in with Claude, which is a beta service.